**CLAUDE.md in anthropic-sdk-ruby on unverified API claims**

CLAUDE.md, the contributor guide for the Anthropic Ruby SDK, counts unverified claims about the API among its common mistakes. Doc comments, error messages and PR text that say "the API rejects X" or "model Y requires Z" are to be checked against the official Claude API docs. A third-party page or a bug report is not an acceptable basis for such a statement.